Claude Haiku 5.5 is Anthropic's fast, low-cost model, aimed at workloads where requests are numerous and response time matters. Typical jobs are classification, routing, extraction and sub-agent tasks. It is the current Haiku, and it is the version to choose when someone asks for "Haiku" without giving a number. Its predecessor is Claude Haiku 4.5, which Anthropic still serves as the previous generation.